A comment thread in which each comment contains a list of further comments is naturally described by a schema that refers to itself. Claude structured outputs (JSON outputs and strict tool use in the Claude API) do not support such recursive schemas. Non-recursive reuse is fine through `$defs` and `$ref`. Alternatives can be written with `anyOf`, combinations with `allOf`, a fixed set of values with `enum`, and a single value with `const`:

```json
{
  "anyOf": [
    {"type": "string", "enum": ["open", "closed"]},
    {"const": "archived"}
  ]
}
```